**Q: Is the MCP interceptor spec final yet? What has to happen before the working group calls it done?**

As of the Model Context Protocol (MCP) Interceptors Working Group's charter of 2026-04-21, it was not final: SEP-1763: Interceptors carried Draft status. Getting a SEP (an MCP specification proposal) accepted is one of the group's success criteria. The accepted SEP must define three things. First is the interceptor primitive with its two types, validators, which inspect and return pass/fail decisions, and mutators, which transform context payloads. Second are lifecycle event hooks, for operations such as tool calls, resource reads, prompt gets, sampling and elicitation. Third is trust-boundary-aware chain execution. Acceptance is only one criterion; others cover SDK implementations, a sidecar runtime, CLI tooling and interoperability.